**Changed only the model name, now every call returns 400**

*Nightly TypeScript job, fine for ages on an older Claude model. Swapped the model to `claude-opus-5-6`. Request still has `thinking: {type: "enabled", budget_tokens: N}` with our usual number. Is the number out of range?*

The value isn't the issue; the field is. Claude Opus 5.6 rejects `budget_tokens` with a 400, as do Claude Sonnet 5.6 and Claude Opus 5.5. The `enabled` plus `budget_tokens` form belongs to older models, while these three accept adaptive thinking only. Send this instead:

```typescript
const stream = client.messages.stream({
  model: "claude-opus-5-6",
  max_tokens: 64000,
  thinking: { type: "adaptive" },
  messages: [{ role: "user", content: "Summarize last night's build log" }],
});
```

Deleting the `thinking` line works too, since adaptive is what these models use when it is absent. Don't switch to `disabled` as a workaround, because that also returns a 400 on all three.